**Avoiding missed late events when polling Claude for Government audit data**

Events in the Claude for Government Compliance API can show up later than a newer event, so resuming exactly at the newest timestamp risks skipping some. The typical fix is a one-hour overlap: take the newest `created_at` from the run and subtract an hour. Do this only after reading every page, which means following `after_id=<last_id>` until `has_more` comes back false and forwarding each event along the way. The resulting time is the watermark, which the next run sends as `since=<watermark>`.